**Can I talk to the Claude app on my phone instead of typing?**

*My thumbs get tired writing long messages on a phone keyboard. Is there some way to just say what I want to ask Claude?*

Yes. The feature you want is called dictation, and it is part of both Claude for iOS and Claude for Android. With dictation, you speak your prompt out loud rather than typing it, and the app turns what you said into a written message. That message shows up as text in the chat, and Claude answers it in text. You start it from the microphone icon on the right side of the chat input field. Every Claude plan includes it, though support for languages other than English is in beta.